Noor manages releases and wants a checklist to appear whenever someone asks for a production deployment. She needs to pick the moment to watch, the text to inspect and the comparison.

In the hookify plugin (anthropics/claude-plugins-official), those choices are the event, field and operator. The writing-hookify-rules skill lists five event types: `bash` (Bash commands), `file` (file edits), `stop` (completion checks), `prompt` (user input) and `all` (all events).

Condition fields depend on the event: `command` for bash; `file_path`, `new_text`, `old_text` and `content` for file; `user_prompt` for prompt. The operators are `regex_match`, `contains`, `equals`, `not_contains`, `starts_with` and `ends_with`.

Since Noor is watching user input, her frontmatter includes:

```yaml
event: prompt
conditions:
  - field: user_prompt
    operator: contains
    pattern: deploy to production
```